# How to delete an RBAC Group's Claude Code managed settings

The Claude Code Managed Settings API lets an organization remove the Claude Code managed settings that belong to one RBAC Group. The API is in beta, and only Claude Enterprise organizations can use it.

**1. Get the right key.** The delete call accepts an organization-level Admin API key that carries the `write:claude_code_managed_settings` scope.

**2. Find the group's ID.** The only path parameter is `rbac_group_id`, a string that identifies the RBAC Group and begins with `rbac_group_`, as in `rbac_group_012rppKaSVsmTo6NqRDXQXNF`.

**3. Send the request.** Use the `DELETE` method on `/v1/organizations/claude_code/managed_settings/rbac_groups/{rbac_group_id}`:

```bash
curl https://api.anthropic.com/v1/organizations/claude_code/managed_settings/rbac_groups/$RBAC_GROUP_ID \
    -X DELETE \
    -H 'anthropic-version: 2026-10-21' \
    -H 'anthropic-beta: ce-claude-code-managed-settings-2026-10-06' \
    -H "Authorization: Bearer $ANTHROPIC_API_KEY"
```

You may leave out `anthropic-version`, which is optional. You may not leave out `anthropic-beta: ce-claude-code-managed-settings-2026-10-06`. Without that header the API answers `404`, and it gives the same status to an organization that is not enabled for this beta.

**4. Check the reply.** Success is HTTP 200 with a `BetaDeletedClaudeCodeRBACGroupManagedSettings` object:

```json
{
  "rbac_group_id": "rbac_group_012rppKaSVsmTo6NqRDXQXNF",
  "type": "claude_code_rbac_group_managed_settings_deleted"
}
```

The object has two fields. `rbac_group_id` holds the group's ID, and `type` always has the value `claude_code_rbac_group_managed_settings_deleted`.